Your code may name one Claude model while something else picks the one that answers. Keep the conversation whole when that happens, including the thinking blocks that carry earlier reasoning, and do the same after another provider's model takes a turn. Two cautions apply. The chosen model might not accept system messages, which is possible on any switch, and a turn containing a `fallback` block follows a separate rule for blocks to leave out. Preserved thinking covers these switches made by a router, a refusal fallback or a server-side fallback.